Last year an industrial design firm set its Claude conversation retention period to one year. This spring the lead developer asked for it to be raised to three, hoping that older laptop sessions about a shelved prototype would reappear in the team's lookup tool. They didn't.

These are local session transcripts in the Compliance API, meaning transcripts of sessions on users' machines. Their default retention is 6 years, but a finite custom conversation retention period set by the organization replaces that default, even when the custom period is shorter. Lengthening the period later doesn't restore transcripts that have already expired, so the prototype sessions that aged out under the one-year setting are gone.

From here on, the tool should flag each local transcript that must be kept past the configured period and export it to the firm's own storage before it expires.